**Can Anthropic read an agency's desktop chats?**

An agency reviewer who asks whether Anthropic can read employees' desktop conversations gets the answer no, for three reasons. Transcripts are stored locally, on each person's workstation. Nothing server-side logs the body of a request or a response. Each request to the model travels through to the model endpoint and is not kept afterward. Claude Desktop on Claude for Government works this way. Records from the Claude for Government web app are a separate topic that this answer doesn't cover.